**Turning thinking off explicitly on a retry**

A subtitle-translation tool sends requests to claude-sonnet-5-5 with no `thinking` field. For refusals retried on another model, the developer wants thinking explicitly off, but worries that adding a field will invalidate the refusal's credit token.

Fallback credit (Claude API beta `fallback-credit-2026-07-01`) normally requires `thinking` to match between the refused request and the retry. It allows this particular addition: if the refused request left out `thinking`, the retry can include

```json
{"thinking": {"type": "disabled"}}
```

The allowance has one limit. A token from a request sent with `server-side-fallback-2026-07-01` lets a retry leave out a field whose value the fallback model rejects, such as `output_config.effort` or `output_config.task_budget`. A retry that leaves out a field under that rule can't also send `{"type": "disabled"}`, and must keep `thinking` absent.